The Bitrise MCP Server is described in its Claude marketplace listing as giving AI assistants "secure, full access to the Bitrise mobile CI/CD platform." CI/CD stands for continuous integration and continuous delivery. The listing says that this access lets a user manage the entire mobile delivery pipeline conversationally, that is, by talking with an AI assistant.